A Gate 3 yes in Chain 1 of Claude for Manufacturing, the estimator's confirmation of a part design, leaves four things uncovered according to `approval-gates.md`. A later drawing revision is a different part until someone has looked, so it re-runs the design step and comes back to Gate 3. The hours are derived after the yes and shown at Gate 4 with their basis. The price belongs to Gate 4. Cost-down ideas the model produced stay internal and are never offered to the customer through this gate or any other.